Personal preferences in Claude are reached separately from the sections of the new Organization settings menu on Team and Enterprise plans. Suppose you are reviewing organization pages and decide to adjust something that applies just to you. The route goes through your profile menu: open it, then choose the item named "Settings."